**Which headers belong in the wrapper's signature?**

Kenji is writing a typed HTTP wrapper for a hospital-supplies distributor's back office. One function fetches the details of a single Claude model, and he has to decide which request headers to expose as arguments and whether to mark them as required.

The function calls the Get a Model endpoint of the Claude Models API, `GET /v1/models/{model_id}`. That endpoint lists two headers, `anthropic-version` and `anthropic-workspace-id`. Both are strings and both are listed as optional, so Kenji can model each as an optional string argument.

In curl they look like this:

```bash
-H 'anthropic-version: 2026-10-21'
-H "anthropic-workspace-id: $ANTHROPIC_AWS_WORKSPACE_ID"
```

The example requests for the Claude API, Claude Platform on AWS and Google Cloud (Anthropic managed) all send `anthropic-version`. The Claude Platform on AWS example is the one that also sends `anthropic-workspace-id`.